Names and email addresses reach an app inside the ID token when people sign in with Claude, a feature that is still in beta. Each detail has its own scope. For the address, the app requests `email`, and for the name, it requests `profile`. Because both details travel in the ID token, both scopes require the scope that yields that token in the first place, which is `openid`. An app that only needs the address can request `openid email` and leave `profile` out.